**Q: I set Claude Fable 5.1 to `max` effort to rewrite a long report. It took ages before any reply appeared, and output tokens were far above the report's length. Why?**

The model may have written much of the report twice. At `xhigh` effort, and even more so at `max`, Claude Fable 5.1 can spend longer thinking before it begins the reply. When one request calls for a long deliverable, such as a full rewrite of a lengthy document, it might draft a large share of that text during thinking and then produce it again as the answer. The result is a longer wait and a higher output token count. The simplest remedy is to run such requests at `high` effort.